**Files missing after `rsync -H` into a Cowork folder**

*I brought a directory into a folder connected to Cowork with `rsync -H`. It printed an error, and some filenames aren't in the copy. What happened?*

Your directory holds hard-linked files (one file with several names), and a folder connected to a Cowork session can't have hard links made in it. `cp -a`, `rsync -H`, and `mv` from outside the folder all report an error on such a directory, and the copy ends up with only one name of each hard-linked file. Extracting an archive that holds hard links has the same result.

Use one of these instead:

```
cp -r
rsync         # without -H
```